The call `client.beta.dreams.cancel(dream.id)` in the Python SDK changes a `pending` or `running` dream to `canceled` immediately. Dreams are asynchronous jobs, in research preview in Claude Managed Agents, that write a reorganized memory store. Issuing the call against a dream that is already `canceled` is an idempotent no-op. The `usage` fields might keep changing for a few seconds while in-flight work winds down, so poll the dream until they stabilize if the final count matters.

```python
client.beta.dreams.cancel(dream.id)
```